Ordinary containers are all that the developer of a ski resort's snow-report tool has ever run, and she would like her agent's shell commands to run in them too, simply to avoid learning something new.

Familiarity is not the case that `runc`, the standard container runtime, is meant for in self-hosted Claude Managed Agents. On Kubernetes, the product uses a sandboxed runtime, gVisor or Kata, to separate agents' commands from the node's kernel, and Anthropic recommends using one of the two. `runc` is the fallback for nodes that can run neither.

The price of that fallback is isolation. With `runc`, whatever an agent executes shares the kernel of the node, and a flaw in that kernel can give the agent control of the node along with every pod on it. She should first find out whether her nodes can run gVisor or Kata, and use one if they can.